`email_updates_from_anthropic_enabled` identifies a change to an organization's "Email updates from Anthropic" setting in the Claude Compliance API. The entry belongs to the `updates` array of a `ClaudeOrganizationSettingsUpdated` activity returned by `GET /v1/compliance/activities`. A null `previous_value` means the setting had not been set for the organization, so the default, which is on, applied before the change.

```json
{
  "type": "email_updates_from_anthropic_enabled",
  "current_value": false,
  "previous_value": null
}
```